Classmethod described its situation before adopting Claude Code this way: "Engineers were unable to dedicate sufficient time to the tasks they should be focusing on." Anthropic's customer story about the Japanese cloud integrator adds that the gap between available developer hours and project requirements continued to widen, which threatened the company's ability to meet client expectations while maintaining code quality.